A `view` request from Claude's text editor tool arrives as a `tool_use` content block in the Messages API response:

```json
{
  "type": "tool_use",
  "id": "toolu_01A09q90qw90lq917835lq9",
  "name": "str_replace_based_edit_tool",
  "input": {
    "command": "view",
    "path": "primes.py"
  }
}
```

The application extracts the path, then reads the file's contents or, for a directory, lists what it holds. It returns the outcome by continuing the conversation with a new `user` message containing a `tool_result` content block.